**The cache breakpoint and what must match before it**

The cache breakpoint is the point up to which Claude prompt caching compares a request with a recent one. Everything before it has to be identical, byte for byte, for a hit. The prefix is hashed in a fixed sequence: `tools`, then `system`, then `messages`. Since the top-level `system` field comes ahead of the whole conversation, appending a single sentence to it changes the hash, and the Messages API request misses the cache for the system prompt and every cached message behind it.